Ingrid works in IT support and uses Claude on a personal account at home. When she is asked to verify her age, professional habit kicks in: before sending a selfie or a document photo to an outside company, she wants to know whether anyone independent has examined that company.

Both providers that Anthropic uses for Claude's age verification, Yoti and Persona, are independently audited for SOC2 compliance. The statement covers the two of them, so it holds whichever provider handles Ingrid's check. Two further points bear on her decision. The provider deletes her selfie, document images and any biometric information after her age is checked. Anthropic doesn't store her ID or image, although it keeps the result of the check and details about it.